**Q: I've been using `ant auth login` locally for the Chat SDK × Managed Agents quickstart, so my deployed copy should pick up the same credentials, shouldn't it?**

A: It won't. CLI credentials from `ant auth login` exist only on your machine. Once the app leaves the local Node server, credentials travel as platform config, so set these three as environment variables or secrets on the hosting platform:

```
ANTHROPIC_API_KEY
CLAUDE_AGENT_ID
CLAUDE_ENVIRONMENT_ID
```

This is why a deployed host mounts `deployedApi()`, the deployment version of the quickstart's API app. When config is missing, it returns a 500 that names the missing variable, instead of failing deep inside the SDK on the first call.